# How to Pick Up an Earlier Claude Code Session

Claude Code, Anthropic's agentic coding tool for the terminal, gained several ways to return to past conversations in releases 2.1.27 through 2.1.32.

**Read the hint when you quit.** Version 2.1.31 added a session resume hint that appears on exit and shows how to continue the conversation later.

**Resume with `--resume`.**

```bash
claude --resume
```

Two releases changed how this flag works. In 2.1.30, the session index was replaced with lightweight stat-based loading and progressive enrichment, which reduced the memory that `--resume` uses by 68% for users with many sessions. In 2.1.32, `--resume` was updated to reuse by default the `--agent` value specified in the previous conversation, so a session started with a particular agent comes back with that agent.

**Resume from a pull request.** Version 2.1.27 introduced the `--from-pr` flag, which resumes sessions linked to a specific GitHub pull request (PR). The flag accepts either a PR number or a PR URL:

```bash
claude --from-pr <PR number or URL>
```

The same release began creating that link automatically: when a PR is created via `gh pr create`, the session is linked to it.

**Summarize part of a conversation.** Version 2.1.32 put a "Summarize from here" option in the message selector, which allows partial summarization of a conversation instead of summarizing all of it.

| Goal | What to use | Release |
|---|---|---|
| See how to continue later | Resume hint on exit | 2.1.31 |
| Keep the earlier `--agent` value | `--resume` | 2.1.32 |
| Find the session behind a PR | `--from-pr` | 2.1.27 |
| Summarize only part of a conversation | "Summarize from here" | 2.1.32 |